Will the Claude API hand a declined request to a different model on its own? No. Unless the developer has asked for that behavior, a response with the stop reason `"refusal"` is where the request ends, and nothing else serves it. The mechanism that changes this outcome is called refusal fallbacks, and it takes effect only after the application opts in, for example through the beta `Fallbacks` setting in the Anthropic C# SDK.